**Scopes and limits of `validate_repository` and `validate_archive`**

`validate_repository` and `validate_archive`, the plugin marketplace validation endpoints in the Claude Enterprise Plugins API, accept an Enterprise Admin API key with either `read:plugins` or `write:plugins`. A key whose only scope is `read:org_audit` or `read:compliance_org_data` cannot call them. For rate limiting, each validation counts as a read, and there is an additional cap of 10 validations a minute for each organization, shared across the two endpoints. Validations leave no record on the Activity Feed.